**A rotating JWT for calls to `auth.claude.com`**

Linking a customer's Claude organization involves back-end requests to `auth.claude.com`, and these carry a credential that changes over time. It is a JWT obtained from the developer's identity provider, with the OAuth app's **Expected audience** as its audience. Since it rotates, sample code for the Linked billing beta opens its file on every request and doesn't hold on to the value from an earlier read. The JWT is called a client assertion, and the variable naming its file is `CLIENT_ASSERTION_FILE`.